Seven tool names, `cancel_workspace_deletion`, `create_api_key`, `automation_upcoming`, `ai_credits_status`, `billing_status`, `activate_live_gateway` and `charge_saved_method`, appear together with invoice, client and reporting tools in one Claude marketplace plugin's tool list. They belong to BillingMart's MCP server, which connects Claude to a user's BillingMart workspace and keeps each tool within that user's existing access rights.